**Clear OAuth in the MCP Inspector web client**

**Clear OAuth** appears in the MCP Inspector web client for a server with stored OAuth credentials, in two places: a header icon to the right of the disconnect button, and a button on the server's card in the list, connected or not. Both ask for confirmation, since clearing deletes the stored tokens and client registration, revokes the grant unless **Revoke tokens on clear** is off, and ends a live session. The next connect runs a fresh authorization flow. **Clear stored OAuth state**, in the server's OAuth Settings, also removes its tokens and client registration.